**Filtering usage and cost reports by parent organization in Java**

Filtering or grouping usage and cost reports by parent organization became possible in the Anthropic Java SDK on 2026-11-09, with version 3.7.0. An earlier change, on 2026-10-23, had marked the older reports as legacy and introduced usage and cost reports by dimension. That earlier release, which also brought support for message threads to the SDK, was version 3.2.0.